Making the repository `https://github.com/org/repo` available at `/workspace/repo` in a Claude Managed Agents session is done by mounting it as a session resource when the session is created. A Go program supplies the repository URL, the mount path and a GitHub authorization token. These are set on `anthropic.BetaManagedAgentsGitHubRepositoryResourceParams`, placed under `OfGitHubRepository`, and handed to `client.Beta.Sessions.New` in the `Resources` field of `anthropic.BetaSessionNewParams`.

```go
repo := &anthropic.BetaManagedAgentsGitHubRepositoryResourceParams{
    URL:                "https://github.com/org/repo",
    MountPath:          anthropic.String("/workspace/repo"),
    AuthorizationToken: "ghp_your_github_token",
}
resources := []anthropic.BetaSessionNewParamsResourceUnion{{OfGitHubRepository: repo}}
```